**My writer agent never sees the web, so can its tools run unchecked?**

*We run a lead, a web fetcher and a writer in one Claude Managed Agents session. The writer has no web tools, so I planned to set everything it holds to `always_allow`. Fine?*

No. In Claude Managed Agents (beta), the fetcher builds its results from untrusted pages, and the lead agent can forward that text to the writer in a task. Page content can therefore still reach the agent that changes files or records. Keep the permission policy on the writer's tools at `auto` or at `always_ask`, where a person approves each call.

The fetcher has remaining exposure too. It can send some of what it reads to the sites on its `web_fetch` list, and to the search provider inside its queries.